Empty thinking text in a streamed Claude API response is the default behavior on Claude Opus 4.7 and later, Claude Sonnet 5 and later, Claude Fable 5/5.1/5.2 and Mythos 5/5.1/5.2. On these models the thinking display defaults to omitted, so visible summaries require an opt-in. A Python SDK developer who wants them adds the `display` field with the value `"summarized"` to the `thinking` argument of `client.messages.stream()`:

```python
thinking={"type": "adaptive", "display": "summarized"}
```